The dpa-review skill in the privacy-legal plugin (Anthropic's claude-for-legal GitHub repository) takes a position on how federal sectoral law relates to state consumer privacy law. It holds that a federal overlay usually supplies the controlling substantive restriction, not just an exemption from the state law. Its example is a Data Processing Agreement that is "exempt" from CCPA under § 1798.145(e) because it is GLBA-covered. That agreement is still subject to the GLBA restrictions, since "the CCPA exemption moves the governing framework, it doesn't eliminate it."